A developer working from a laptop expects to see her cloud session and the session on her home workstation among the places Claude can message. She runs `/list-agents` in Claude Code and finds only local entries.

Those two kinds of session are listed only while the current session is connected to Remote Control, the connection over which a message reaches a session on another of your machines. With that connection active, `/list-agents` adds her cloud sessions and her Remote Control sessions on other machines. Rows for other machines carry the label `Remote Control`. If the workstation session's Remote Control connection has dropped, its status reads `offline`. Starting a conversation with a session on another of her machines requires Claude Code v2.1.225 or later.